**I've used Artifacts in Claude plenty. Aren't the visuals people mention just Artifacts opening in the side panel?**

Not quite. An inline visual, meaning a diagram, chart or tool that Claude builds in response to your question, shows up within Claude's answer, in the flow of the conversation. It does not open in a side panel. For someone who knows Artifacts, the closest description is a lighter version of them: the visual sits next to the explanatory text, and the chat continues from there. The two connect, because you can ask Claude to turn an inline visual into an artifact. Inline visuals are available on claude.ai web and the desktop apps, on all plans while in beta.